An art history student is puzzled that instructions for making pictures with code would have Claude write prose before any program. The explanation lies in how the algorithmic-art skill, part of Anthropic's anthropics/skills GitHub repository, frames the work. It says: "Algorithmic philosophies are computational aesthetic movements that are then expressed through code."

The skill offers a comparison that the student would recognize. Creating the philosophy is like writing a manifesto for a generative art movement, and the next phase is writing the algorithm that brings that manifesto to life. So the prose is the first of two steps. Claude writes the philosophy as a .md file, then expresses it as p5.js generative art in .html and .js files.